**Model deprecations in the Anthropic C# SDK, February to June 2026**

`haiku-3` was deprecated in the Anthropic C# SDK in version 12.8.0, released on 2026-02-19. Claude Sonnet 4 and Claude Opus 4 were both marked as deprecated in version 12.15.0 on 2026-04-14. Claude Opus 4.1 was marked as deprecated later, in version 12.26.0, which was released on 2026-06-05.